The buyer-list skill belongs to the Investment Banking plugin in Anthropic's GitHub repository anthropics/financial-services. It builds and organizes a universe of potential acquirers for sell-side M&A processes, meaning mergers and acquisitions work done for the company being sold. The skill identifies strategic and financial buyers, assesses how well each one fits, and prioritizes outreach. Its description names three occasions for using it: preparing for a sell-side mandate, building a buyer universe, and evaluating potential partners.